**`/desktop` and `claude --desktop` for API key and Console sign-ins**

`/desktop` and `claude --desktop` became available in Claude Code 2.1.347 to people who are signed in with an API key or a Console account. The first is typed inside a session and the second on the command line. `/desktop` copies your session to Claude Desktop, and it asks you before it makes the copy.

```
/desktop
claude --desktop
```